The explicit value `{"type": "adaptive"}` adds nothing on a Claude model that already thinks by default, such as Claude Opus 5.5 or Claude Sonnet 5. In the Messages API, a request to such a model carrying the fragment below is treated the same as one with no `thinking` field, in behavior and in caching.

```json
{
  "thinking": {"type": "adaptive"}
}
```

The equivalence holds only for default-thinking models. On Claude Opus 4.8, for example, omitting the field leaves thinking off.